**Q: In my terminal, I want Claude Code to sit and wait for every MCP tool call to finish instead of sending it to the background. Is there a setting?**

Yes. Set the environment variable `CLAUDE_CODE_MCP_AUTO_BACKGROUND_MS` to `0`. In an interactive Claude Code terminal session, Claude then waits for every MCP tool call until the call ends. That includes MCP tasks, the long calls that run as jobs on the server. One place to set it is the `env` block of `settings.json`:

```json
{
  "env": {
    "CLAUDE_CODE_MCP_AUTO_BACKGROUND_MS": "0"
  }
}
```

While Claude waits, the tool call time limits (wall-clock limit and idle timeout) apply for the whole task. Reaching one, or pressing `Esc`, ends the call, and Claude Code asks the server to cancel the task.